**Are organizations actually getting faster at fixing the vulnerabilities attackers are known to exploit?**

No, the figures that Anthropic Cybersecurity Lead Michael Moore cited point the other way. In "Seven security projects for defenders to start now" (December 18, 2026), he drew on Verizon's latest Data Breach Investigations Report. According to Verizon, organizations fully remediated only 26% of the CISA Known Exploited Vulnerabilities found in their environments in 2025, compared with 38% the year before. The same report found that the median time to full resolution rose from 32 days to 43. Moore used these numbers in his case for shortening vulnerability and patch timelines, the fourth of his seven projects.